The owner of a small fabrication shop works in Cowork and has no way to set environment variables. She still needs her quotes priced on her own labor and overhead figures.

The Claude for Manufacturing plugin has a second route for her: the plant's rates file. It is meant for anyone who cannot set an environment variable, which includes every Cowork user. Step 10 of the `onboarding` skill writes a `## Plant rates` block, but only after the plant has seen the values and said yes. The block is kept on the private `Plant rates: <company>` page in the user's Claude account.

With the values on that page, the `### Commercial rates` section of the plant profile records each rate's state only. If an environment variable is later set for a rate, the variable wins.